**Eddie AI: Editing Interview Footage Through Claude**

Eddie AI is a plugin listed in the Claude marketplace for people who work with recorded interviews. Its listing says that it turns hours of interview footage into a cut that can be finished in Premiere Pro, DaVinci Resolve or Final Cut Pro (FCP).

The work is divided among three parties. The user uploads footage to Eddie, gives Claude the link to the project, and then asks for what is needed. Claude reads the transcripts and checks the shots. Eddie builds the edit.

The listing also makes three claims about how Eddie treats raw material. First, it syncs multicam footage, meaning recordings of the same scene made by several cameras. Second, it handles audio that was recorded separately from the video. Third, it logs A-roll and B-roll. A-roll is the primary footage, such as a person speaking in an interview, and B-roll is the supplementary footage cut in around it.

Once an edit exists, it can leave Eddie in two forms. The user can export the timeline, which is the ordered arrangement of clips in the edit, to Premiere, DaVinci Resolve or Final Cut Pro. Alternatively, the user can render an MP4 video file.